**Killed-install reporting for Claude Code on Windows, WSL, macOS and Linux**

On a Windows machine, whether Claude Code's installer can report a killed install depends on how it was run. An install inside WSL goes through the same script as macOS and Linux, while a native Windows install uses its own scripts. Only the macOS and Linux script contains the line `Installation was killed before it could finish`. You may therefore see that line on macOS, on Linux or in WSL, but never from the native Windows install scripts.